**Repeated output when a turn resumes (TypeScript SDK beta)**

After a content block is cut off, the resuming response sends that block again. On beta streams in the Anthropic TypeScript SDK, with `resumption` enabled and the `resumption-2026-10-08` beta, handlers for `text`, `thinking`, `inputJson` and `citation` are not called for the repeated portion, although the snapshots passed to those handlers contain it. The message that was cut off has a second consequence: the unfinished block's text is omitted from the final text, and the promise rejects when nothing else is left. The `MessageStream` method with that behavior is `finalText()`.

```ts
stream.on('text', (textDelta, textSnapshot) => {
  // textSnapshot includes the repeated output
});
```